**Q: I pulled all of our current users to study behavior patterns. That's the full population, so there's no bias to worry about, is there?**

There is. The `/validate-data` skill, in the data plugin of Anthropic's knowledge-work-plugins repository, lists this case under survivorship bias, which it defines as analyzing only entities that exist today while ignoring those that were deleted, churned or failed. An analysis of "current users" misses churned users. The skill gives two more examples: looking at "companies using our product" ignores those who evaluated and left, and studying "successful" outcomes without the "unsuccessful" ones has the same flaw. Its prevention is a single question to ask before drawing conclusions: "who is NOT in this dataset?"